**Q: I want to send raw HTTP to Claude on Google Cloud (Anthropic managed). Can I reuse my Claude API headers and just change the host?**

No. A request to Claude Models on Google Cloud (Anthropic managed) departs from a Claude API request in three places:

- **Base URL:** a project-scoped URL on `claude.googleapis.com` replaces `https://api.anthropic.com`.
- **Authentication:** send an `Authorization: Bearer` header carrying a Google access token. Don't send `x-api-key`, since the service doesn't use API keys.
- **Workspace:** the workspace ID is part of the URL. Don't send an `anthropic-workspace-id` header.

In Python you can skip this work. The SDK's `AnthropicGoogleCloud` client handles all three differences, which is why swapping it in for `anthropic.Anthropic()` is enough to run a sample that uses supported features.